The `build-agent` skill in Anthropic's Small Business plugin tells Claude to confirm a task's shape in one pass rather than many, once the task has been extracted from the conversation. The confirmation is a single block that lists the numbered steps and the rules Claude picked up, followed by one question. In the skill's example, the block opens with "Here's what I think this is:", lists five steps about checking carrier commissions against a CRM, states the rules, and ends with "Right?".